**My `combined_df` is `None` in the Claude MongoDB RAG notebook. I expected an empty DataFrame at worst. What happened?**

No file was downloaded successfully. In the Claude Cookbook tutorial "How to build a RAG system using Claude and MongoDB" (March 6, 2024), the Python function `download_and_combine_parquet_files` collects one pandas DataFrame per downloaded Parquet file in the list `all_dataframes`. When that list is empty, it prints "No dataframes to concatenate." and returns `None`. Otherwise it merges the frames, and `ignore_index=True` reindexes the combined result.

```python
if all_dataframes:
    combined_df = pd.concat(all_dataframes, ignore_index=True)
    return combined_df
else:
    print("No dataframes to concatenate.")
    return None
```

Check the cell output for failure messages, which show each URL and its status code.